**Showing users the readable part of a Claude response (Python)**

Once a Python application for Claude on Google Cloud's Vertex AI works with full message objects, it needs a step that produces displayable text for the final answer. A message can contain both text blocks and tool use blocks (Claude's requests to run a function), so the step filters on `block.type == "text"` and combines every match with `"\n"` between them. A small function written for this purpose can be named `text_from_message`.

```python
def text_from_message(message):
    return "\n".join(
        [block.text for block in message.content if block.type == "text"]
    )
```